Thinking blocks have to be stored and returned to the Claude API for as long as a tool loop is running. These blocks are the parts of a response that carry a summary of the work Claude did before answering. In a tool loop, sending them back is a requirement. In other turns it is only a recommendation.